**Setting the cron schedule for Access Transparency log verification. Would hourly be overkill? Anything to persist between runs?**

Hourly is a reasonable cadence for Anthropic's transparency log (beta), and daily is the minimum, so pick an interval no longer than a day.

Persist the last checkpoint you verified, somewhere durable. A checkpoint is the signed text that commits to every entry in the log at that moment. On the next run, a consistency proof from that saved checkpoint to the latest one shows that the history you already observed only grew. A job that discards it learns that the log is consistent today and nothing more. It cannot establish that the log has stayed consistent since monitoring began.